**Q: I'm curious about the odd cases with multi-round MCP tool calls. What if a tool finishes with nothing in it, or keeps asking for input forever? Can I see those in the Inspector?**

Both cases have a tool in the MCP Inspector's test config `test-servers/configs/mrtr-showcase-http.json`, a modern (2026-07-28) server for multi-round tool results (MRTR), the pattern where a tool returns `input_required` and the client retries `tools/call` after answering.

For the empty finish, call `mrtr_empty`. It runs one elicitation round and then completes with an empty result that has no `content` and no `structuredContent`.

For the endless case, call `mrtr_loop`. That tool never completes, so the client does not retry indefinitely: it stops when it hits its `MRTR_MAX_ROUNDS` limit.